**From display size to `action`, `coordinate`, `duration` and `text`**

The properties `action`, `coordinate`, `duration` and `text` appear in the long schema that tells Claude how it can interact with a computer, yet the developer does not write them. They come from the automatic expansion of a small schema that includes the display size. This is how the Claude Academy course "Claude with Amazon Bedrock" presents the computer tool, in a lesson written for the version named `computer_20250124`.